Planning week has begun at a company whose library-catalogue software is entirely in Go. The architect wants Claude to answer patrons' questions and to call the catalogue's own lookup functions, and she has pencilled the Agent SDK into the design.

That line of the plan has to change, because the Agent SDK is not yet available for Go. What Go does have is the Claude API Go SDK, which supports two things relevant to her. It supports the Claude API itself, so the service can send patrons' questions through `client.Messages.New`. It also supports tool use with `BetaToolRunner`, which is the part to look at for the lookup functions. Tool use through `BetaToolRunner` is in beta, a status that her design notes should record.

The SDK is installed with:

```bash
go get github.com/anthropics/anthropic-sdk-go/v2
```